A finance analyst at a software consultancy is drafting next year's tooling budget and needs to know how the company would pay for Claude Code if it subscribes through Anthropic. The answer depends on which of the two organization plans it picks.

Claude for Teams is billed as a per-seat subscription, and pay-as-you-go (PAYG) billing is also available on it. Teams is self-service, and its prices appear on the pricing page at claude.com/pricing, so she can start her estimate from the number of seats. Claude for Enterprise works differently: its pricing is arranged by contacting Anthropic sales. If the consultancy needs what Enterprise adds, namely domain capture, role-based permissions and compliance API access, she has to talk to sales to fill in that budget line. Both plans offer centralized billing and include Claude on the web alongside Claude Code.